**`claudeCode.newLook` in the VS Code extension**

`claudeCode.newLook` is the setting in the Claude Code extension for VS Code that controls the panel's new look. Version 2.1.339 (December 7, 2026) changed new installs to start in that new look. Turning the setting off in the settings is the way to go back to the earlier look.